Priyanka coordinates volunteers for a community garden and is writing a welcome message for new members. Several of them have Android phones and want to try Claude for planting questions. Her draft has a paragraph of search directions, and she would prefer a single link that lands everyone on the right page.

Claude for Android has a direct Play Store listing that she can paste into the message:

```
https://play.google.com/store/apps/details?id=com.anthropic.claude
```

A volunteer who follows the address arrives at the app listing and clicks "Install" to start the download. This route is an alternative to searching the Play Store for "Claude by Anthropic," and both lead to the same listing. Priyanka adds one line noting that the app supports Android 8.0 Oreo and above.